A quality lead named Hannah doubts machine-translated code, and she equally doubts automated critics that raise vague complaints. She asks how each converted file gets checked.

In the Claude Code Migration Kit's translation step, defined by `prompts/04-translation-kickoff.md`, every file gets two adversarial reviewer agents. They work in separate contexts, assume that the translation is wrong, and touch nothing. Each finding must cite either a rule from the migration's rulebook or a source line. Where the two reviewers don't agree, a third rules on the point, and its default is not-confirmed.

Changing code is a separate role. Fix agents apply confirmed findings only, and a fix agent that can't fix something flags it. For Hannah, this means that a reviewer's complaint leads to an edit only when it carries a citation and has been confirmed.